Omar, an IT administrator, finds the tool he wants in the MCP directory, goes to copy its address into his Cowork plugin, and sees that the entry lists no address at all. The create-cowork-plugin skill in Anthropic's knowledge-work-plugins repository explains the gap: some MCP directory entries have no `url` because the endpoint is dynamic.

For these servers, a plugin can make the reference by name instead. A plugin's MCP config, the `.mcp.json` file at the plugin root, lists each server under its name inside `mcpServers`. If the server name in that config matches the directory entry name, it is treated the same as a URL match. Omar therefore gives the server in his config the same name that the directory entry uses.